`GET /v1/compliance/review/notices` lists Safety Notices, Anthropic's messages about Safety Cases or your organization, in the beta Safety Cases API, part of the Compliance API. Poll it with `created_at[gte]` and `order=asc`, and store the largest `created_at` you have read for the next run. Safety Notices never change, and they have neither `updated_at` nor `order_by`. Results can repeat, so match notices by `id`.

```http
GET /v1/compliance/review/notices?created_at[gte]=2026-11-27T18:00:00Z&order=asc
```